Miguel practices law by himself, advising a handful of local companies on their AI tools. Questions about who signs off above him make no sense, because nobody does.

The cold-start-interview skill of the ai-governance-legal plugin, in Anthropic's claude-for-legal repository, has a branch for solo practitioners and small firms without a hierarchy. It tells Claude to skip or reframe the escalation-chain questions. Instead of "who approves above your threshold," Claude asks "when do you call in outside counsel or a colleague for a second opinion." Escalation for Miguel maps to "consult," not "route for approval." His practice profile, the configuration file that the plugin's other skills read, reflects this: the `## Governance team and escalation` section is written around consultation triggers rather than internal approval levels. He reaches this branch by choosing "Solo / small firm (no hierarchy)" as his practice setting.